**`sandbox.filesystem.allowRead` and `sandbox.credentials.preset` for saved logins**

Two Claude Code settings give sandboxed commands access to saved logins. `sandbox.filesystem.allowRead` allows one login, while `sandbox.credentials.preset` set to `"none"` allows all of them. They matter because Claude Code 2.1.341 (December 9, 2026) changed the default: commands running in the sandbox stopped reading saved SSH, cloud and similar logins. That release paused the hiding in Claude Desktop, except with telemetry off or on third-party providers where Claude Code's own settings turn on the sandbox.